# Onboarding memo: who controls web fetch in a Claude organization

Two parties decide what the web fetch tool on the Claude API may retrieve: the organization admin, working in the Claude Console, and the developer, working in each Messages API request.

**The admin's controls.** The Capabilities page of the Claude Console has a setting that turns web fetch off for the whole organization. While it is off, any Messages API request that includes the tool fails with a 400 `invalid_request_error` stating that web fetch is not enabled. While it is on, the admin can use the same page to set allowed or blocked domains for web fetch.

**The developer's domain controls.** The tool definition takes one of two lists. `allowed_domains` confines fetching to the domains named, and `blocked_domains` names domains to stay away from, for example `["private.example.com"]`. The two cannot be combined in one definition.

**The developer's control over where URLs come from.** A model such as `claude-opus-5-6` fetches when a request points at a specific page, and the URL may come from the conversation or from a previous tool result. An application whose own tools return text containing links may not want those links followed. The `url_sources` setting below makes URLs that appear only in client-side tool results unfetchable:

```json
{
  "type": "web_fetch_20250910",
  "name": "web_fetch",
  "allowed_domains": ["example.com", "docs.example.com"],
  "url_sources": {
    "client_tool_results": { "type": "none" }
  }
}
```

Both `allowed_domains` and `url_sources` reduce the data exfiltration risk that arises when untrusted input is processed alongside sensitive data. Residual risk remains, so the tool belongs in trusted environments or with non-sensitive data.